**The previous team set up prompt caching on our Claude API calls, so I can tick that box and look elsewhere for speed, yes?**

Verify it first. An optimization that appears in the code isn't necessarily working, so check the code or logs before you look past it for other gains. For prompt caching, the evidence is cache reads above zero.

If the reads are zero, inspect the request loop. Check whether a cache breakpoint is set, and whether anything edits, trims or reorders earlier messages, `system` or `tools` between calls. Apply the same habit to any other optimization you inherited, such as streaming. Reading code and existing logs costs nothing. Once you've confirmed that the existing pieces work, the remaining levers are the right place to look.